**A user reported a failed tool call about ten minutes ago. Our Claude Enterprise MCP tunnel runs on Docker Compose, and I'm sitting in my home directory on the host. What do I type?**

Change to the install's deployment directory first, because the Docker Compose diagnostic commands run there unless a step says otherwise. Then read the last 15 minutes of both logs, a window that includes your user's call:

```bash
docker compose logs --since 15m tunnel-client
docker compose logs --since 15m mcp-proxy
```

With that output, check the tunnel client's connection to Anthropic, then the TLS handshake between Anthropic and the proxy, then the proxy's routing to your MCP server. On a research preview tunnel, these steps apply only from release 3.0.0 onward.